**SessionStart hook in Claude Code**

SessionStart is a Claude Code hook, meaning a shell command that runs automatically on a chosen event. It fires when a new session begins or an existing one resumes. Whatever the command prints to stdout is added to the conversation context automatically. With the configuration below, Claude begins every session knowing the current git status and the TODO list.

```json
{
  "hooks": {
    "SessionStart": [
      {
        "hooks": [
          {
            "type": "command",
            "command": "git status --short && echo '---' && cat TODO.md"
          }
        ]
      }
    ]
  }
}
```

Common uses include supplying the current git branch and recent commits, loading a TODO list or sprint backlog, and injecting environment-specific configuration details.